**`/doctor` in Claude Code**

`/doctor`, run at the Claude Code prompt, starts a setup checkup that diagnoses issues and can fix them. Claude reports its findings first and asks for your confirmation before changing anything. A similarly named terminal command serves a narrower purpose. It gives read-only installation diagnostics and does not require starting a session:

```bash
claude doctor
```